**Q: Claude Code keeps mentioning `[Image #1]` and I've lost track of which picture that is. Any way to see it?**

A reference like `[Image #1]` in Claude Code is a link, and you can open it. On a Mac, `Cmd+Click` the link. On Windows or Linux, `Ctrl+Click` it. The image then opens in your default image viewer.

This is handy because Claude Code lets you work with multiple images in the same conversation, such as an error screenshot alongside a design mockup. Clicking the reference with the modifier key shows exactly which image Claude is talking about.